Before launching a quiz generator for history teachers, a developer worries about one edge case. The app cuts output at the marker `###` on Claude Sonnet 5.5, which thinks by default. If Claude drafts that marker while planning the quiz, will the reply end before any question appears? He is considering a long random string as a safer marker.

That precaution isn't needed for thinking. On the Claude API, `stop_sequences` are matched only outside thinking. A sequence that Claude writes while it thinks doesn't end the response, so `###` can appear in the reasoning without effect. It is matched once it shows up outside the thinking, such as in the quiz text.

The reverse also follows: `stop_sequences` can't cut thinking short. For a hard limit over thinking and text together, the field is `max_tokens`.